The assistant to a fashion retailer's chief executive has been asked to draft an agenda for a leadership session on AI. He is unsure whether the senior team needs hands-on tool lessons or something else.

For this audience, Anthropic's Enterprise AI Transformation Guide for Retail recommends a focus on strategic decision-making. The guide defines executive leadership as the Chief Executive Officer, Chief Financial Officer, Chief Marketing Officer, Chief Operating Officer and Chief Merchandising Officer. Their learning should cover four things: evaluating AI vendors, understanding competitive implications, assessing return on investment (ROI) in retail-specific terms, and balancing innovation with brand integrity. The assistant can build the session around those four topics and invite the five executives the guide lists.